An online bike shop is building a repair-advice agent on Claude Managed Agents on Amazon Bedrock. The agent needs stored notes about common frame and brake problems, and the developer wants both the agent and the notes defined in Terraform. The open question is which resource names to write.

The Anthropic Terraform provider has dedicated types for this platform. Three resources are available, along with their data sources:

* `anthropic_beta_bedrock_agent` for the agent
* `anthropic_beta_bedrock_memory_store` for the store that holds the notes
* `anthropic_beta_bedrock_memory` for a memory

As `beta_` types, all three call a beta API.

The provider block also reads differently here. On Claude Managed Agents on Amazon Bedrock, `workspace_id` names an Amazon Bedrock project, so the developer points that argument at the shop's Bedrock project.